An award from Anthropic's AI for Science Program is worth up to $20,000 in API credits. Anthropic applies the credits to the successful applicant's account for a 6-month period. The figure is a maximum, so an approved project may receive less than $20,000. The credits pay for API use of standard Claude models and cannot be spent on the Claude web app.